Linking an existing membership or creating a new one from within Claude are the two routes to using the Rocket Lawyer plugin in the Claude marketplace. One of them is needed because the plugin, which connects Claude users with a network of attorneys, requires an account with Rocket Lawyer. According to the plugin's listing, that account is free to start.